Two needs in Claude for Government lead to two different features. If an agency wants Claude in a pane next to the workbook, document, or presentation a user is editing, it deploys the early access Office add-in, Claude for Microsoft 365. If it wants Claude Desktop to read content from Outlook, OneDrive, SharePoint, and Teams, it needs a distinct feature that is set up separately: the Microsoft 365 connector.